**Running something once Claude finishes replying**

Ingrid, a site reliability engineer, wants a script to run whenever Claude Code has finished answering her. She is unsure what counts as one answer, since a single request can set off dozens of file reads and shell commands.

The unit she needs is the turn: one complete response from Claude within a session. A turn begins when you send a message and ends when Claude finishes responding, with any number of tool calls in between. Forty commands after one message still make one turn.

Stop hooks fire at the end of each turn, so a Stop hook is where her script belongs. For scale, a session consists of many turns, while the agentic loop (gather context, take action, verify results, repeat) describes what happens inside a single one.